Twenty-one tools named with a `get_` prefix and three named with a `create_` prefix add up to a total of 24. The three create tools, `create_note`, `create_reminder` and `create_list_entry`, are for a note, a reminder and a list entry. This tool set is the one shown on the Claude marketplace listing for the Affinity plugin.